**I'm about to wrap every Claude call in my .NET service with my own retry loop, since I assume the SDK just fails on the first 429. Is that right?**

No, the Anthropic C# SDK already retries for you. By default it retries certain errors up to two times, so a request gets three attempts in all. These error types are retried:

* Connection errors and timeouts
* 408 Request Timeout
* 409 Conflict
* 429 Too Many Requests
* 5xx server errors

A 429 from the Claude API is therefore retried without any code on your side. An outer loop of your own would run on top of those built-in attempts. If two retries is the wrong number for your service, change it with the client's `MaxRetries` property.